**The per-model token total in the Claude Cookbook**

The `tokens` value in the Claude Cookbook's per-model Python example is the total for one result from the Admin Messages Usage API (`usage_report/messages`). It adds `uncached_input_tokens`, `output_tokens`, cache creation tokens and `cache_read_input_tokens`. Cache creation is itself a sum of `ephemeral_1h_input_tokens` and `ephemeral_5m_input_tokens`, both found in the nested `cache_creation` object. Missing fields count as 0.

```python
uncached = result.get("uncached_input_tokens", 0)
output = result.get("output_tokens", 0)
cache_creation = result.get("cache_creation", {})
cache_creation_tokens = cache_creation.get(
    "ephemeral_1h_input_tokens", 0
) + cache_creation.get("ephemeral_5m_input_tokens", 0)
cache_reads = result.get("cache_read_input_tokens", 0)
tokens = uncached + output + cache_creation_tokens + cache_reads
```